Claude Sonnet 5, which has the Claude API model ID `claude-sonnet-5`, came out on June 30, 2026. Its lifecycle status is Active (legacy). That label means the model can still be used even though a newer Sonnet model, Claude Sonnet 5.6, has become the current one. Anthropic gives the retirement date for Claude Sonnet 5 as not sooner than June 30, 2027, exactly one year after its release.